When an agent deployment on the Claude API platform is run on demand, the run shows up as its own entry among the compliance activities that `GET /v1/compliance/activities` lists. That entry identifies the deployment through `deployment_id`, a value such as "depl_01HX...", and it carries an `actor` too. Its object is `PlatformAgentDeploymentRunTriggered`, and its type is `platform_agent_deployment_run_triggered`. To see only these runs, pass that type to the `activity_types[]` filter, which cannot be combined with `exclude_activity_types[]`:

```
GET /v1/compliance/activities?activity_types[]=platform_agent_deployment_run_triggered
```